**Protection against guessing sign-in codes**

Someone could try to guess another developer's `user_code` by submitting values repeatedly at the `/device` path of a Claude apps gateway. The gateway prevents that with a per-IP rate limit on those submissions, which by default permits 10 in a 600-second window. It belongs to the device-grant sign-in flow and doesn't touch `/v1/messages` inference. In `gateway.yaml` the two numbers are `rate_limits.device_verify.max` and `rate_limits.device_verify.window_seconds`.